Kwame, a cloud architect, wants staff to log in to Claude with Okta and send requests straight to the company's private VPC endpoint for Amazon Bedrock, with no extra server to maintain.

That design doesn't work with identity provider sign-in in Claude Desktop on 3P (Claude Desktop 2.7032.0 or later). Amazon Bedrock endpoints, including VPC endpoints, reject identity-provider tokens. The approach therefore requires `inferenceBedrockBaseUrl`, and it must point to the organization's proxy, which validates the token and calls Amazon Bedrock with its own AWS credentials.

Since Kwame has no proxy, the fit is in-app AWS sign-in, where users sign in through IAM Identity Center inside the app, configured with the `inferenceBedrockSso*` keys. He can optionally set Okta as the SAML identity source for IAM Identity Center, so that users sign in with their existing corporate credentials.